An operations director is tired of assistants that fetch information and then wait for the next instruction. He wonders whether any firm has gotten software to carry a job through to the end. Charlie Flanagan, Chief AI Officer of Balyasny Asset Management, described that shift in an interview Anthropic published on September 17, 2026: "2026 is the year we moved from AI systems that do search to AI systems that do work." Flanagan credited not just the models but the harnesses around them, naming Claude Code as an example. Those harnesses, he said, let the firm's AI solutions take on far more complex and longer-running tasks. The practical difference is in what gets handed over: the firm gives an AI an outcome rather than a prompt, and it keeps working until complete.